While reviewing a colleague's Terraform change, Kofi sees the word "none" written as a plain string for the setting that decides which tools' links an agent may open. He suspects the shape is wrong and checks how it is expressed.

In the Anthropic Terraform provider's `anthropic_beta_agent` resource, the `url_sources` block of the `web_fetch` tool configuration contains `client_tool_results`, for custom tools, and `server_tool_results`, for the web_search and web_fetch tools. Neither is a string. Each expresses its setting through four optional nested attributes: `all`, `except`, `none` and `only`. For `all` and `none` the schema lists no nested fields, while `except` and `only` each hold a `tools` list.

Kofi suggests this form, which lets no custom tool's results contribute fetchable URLs and keeps all results from the two web tools:

```terraform
url_sources = {
  client_tool_results = { none = {} }
  server_tool_results = { all = {} }
}
```